**Q: Does order matter: answer the pending call first, or raise the budget first? Some scripts on that thread are paused.**

Change the budget first. In Claude Managed Agents (beta, header `managed-agents-2026-04-01`) with async tools, the server can pause scripts when the agent has a lot of unread output. If the session is at its budget cap, the server ends those paused scripts once no call on that thread is running or waiting on you.

To save them, raise or remove the session budget before any open call on that thread gets a result. When the call is one that waits on you, do it before you answer. Keep in mind that a running call on the same thread can also get its result, and that sets the same deadline.